**Q: I can POST responder requests and status updates on a PagerDuty incident, so I assume a GET on those same paths shows the history?**

It doesn't; neither endpoint has a GET. The pagerduty-api reference in Anthropic's claude-tag-plugins repository says past ones appear in the incident's log entries (`GET /incidents/{id}/log_entries`), as `responder_request_log_entry` and `status_update_log_entry`.

`POST /incidents/{id}/responder_requests` adds responders. Its body has `requester_id`, `message` and `responder_request_targets`, where each target is a `user_reference` or an `escalation_policy_reference`:

```json
{"requester_id":"...","message":"...",
 "responder_request_targets":[
   {"responder_request_target":{"id":"...","type":"user_reference"}}
 ]}
```

`POST /incidents/{id}/status_updates` sends a status update to subscribers, provided that Status Dashboard is enabled.